# Incident review: a nightly Agent SDK job loaded the wrong Anthropic profile

**What happened.** A nightly job built on the Claude Agent SDK ran on a shared Linux host and authenticated through a Workload Identity Federation profile named `nightly`. A profile is a named configuration file, read by the Claude SDK and the `ant` CLI, that lets a team change environments without editing code. One afternoon an engineer used the job's user account to run `ant auth login` and named a different profile. That night the job loaded the engineer's profile.

**Cause.** The job never set `ANTHROPIC_PROFILE`, so its profile name came from `<config_dir>/active_config`. `ant auth login` writes that file when it names a profile, and also when the file is missing. The Claude Agent SDK and Claude Code follow the same lookup as the Claude SDK: `$ANTHROPIC_PROFILE`, then `active_config`, then the name `default`. The shared order is why the job needed no federation setup of its own, and it is also why the login affected the job.

The job and the engineer shared one directory because `ANTHROPIC_CONFIG_DIR` was unset. On Linux and macOS the directory is then `~/.config/anthropic`, while Windows would use `%APPDATA%\Anthropic`.

**Repair.** The on-call engineer restored the pointer file:

```bash
ant profile activate nightly
```

**Prevention.** The job now sets both variables in its own environment:

```bash
export ANTHROPIC_CONFIG_DIR=/opt/nightly/anthropic
export ANTHROPIC_PROFILE=nightly
```

The value `nightly` matches the file name `configs/nightly.json`, which the team copied into the new directory. If that file is ever missing, the SDK reports an error instead of trying another credential source.